**Where binary data, `ui.csp` and `ui.permissions` appear in an MCP resource**

When a TypeScript Agent SDK application (v0.3.280 or later) reads an MCP resource, a binary item's data arrives base64-encoded in `blob`, and the `ui.csp` and `ui.permissions` values from an MCP Apps server sit in `_meta`. Keys in `_meta` that start with `com.anthropic/` won't be there, since Claude Code reserves that prefix. Apart from that, the server's content items map one to one onto the `contents` entries returned by `readMcpResource()`, which are untrusted HTML that needs sandboxed rendering.